**The token died within minutes, but the link is intact**

An access token that quits working a few minutes after a workspace was archived doesn't always mean that the customer's connection is gone. When the archived workspace was a Linked billing app's earlier default workspace, archived prematurely, a customer who never had a refresh token stays linked. Choose a new default workspace in the Claude Console, then send that customer through the original approval once more under their existing user profile, without unlinking. Linked billing, a beta feature of Claude Platform OAuth, calls this step "approve again".